Whether a referral turned into a visit, and whether that visit led to a healthier patient, are two things health plan partners of Mid-Ohio Food Collective can now see, Anthropic's case study says. Alongside the clinical referrals that arrive through the food bank's FreshTrak Health platform, case managers enter information on what a household needs in housing, income and health, going past the food visit itself. That record, which took the team only weeks to build, is called a self-sufficiency assessment.